"Your organization's managed settings need your approval, which couldn't be asked for here" begins a Claude Code message printed when server-managed settings require approval in the security approval dialog and the command couldn't show that dialog. The reason is that the command couldn't read from the keyboard, which can happen when its input is piped or redirected. The command stops before making any changes.